A new hire at a language-exchange startup is asked to grab the conversation prompts that Claude generated in bulk overnight. She opens the Console, sees that the job has ended, and can't download the output there.

Output from the Message Batches API, which processes Messages requests asynchronously, is available in two places. One is the Console, where downloading works only if your organization's permissions allow it. The other is the `results_url` property on the Message Batch object, which is `null` in the response returned when a batch is first created.

She can read the property by retrieving the ended batch in Python:

```python
import anthropic

client = anthropic.Anthropic()
message_batch = client.messages.batches.retrieve("msgbatch_01HkcTjaV5uDC8jWR4ZsDV8d")
print(message_batch.results_url)
```

Since results can be large, streaming them is better than downloading them all at once.